`/etc/claude-code/managed-settings.json` is the managed settings file that Claude Code reads on Linux. Its contents apply at the highest precedence in Claude Code's settings hierarchy. A dev container is a convenient place to use it for organization policy, since every engineer's machine runs the same image and the same configuration.